**Our owner edits Claude's Slack setup in claude.ai and I use the API. We keep talking past each other. How do the labels match up?**

You're both changing the same settings. An organization owner finds them at **Organization settings > Claude Tag** in claude.ai, and the Claude Tag API (beta, Claude Enterprise only) exposes them as fields. A channel's page labels them like this:

| API setting | Label in claude.ai |
| --- | --- |
| `enabled` | Enable Claude Tag in this channel |
| `instructions` | Channel instructions |
| `model` | Model |
| `environment_id` | Environment |
| `guest_policy` | How should Claude work in channels with guests |
| `reply_mode` | How Claude participates |

When your owner mentions "How Claude participates", for example, the field you want is `reply_mode`.